For a coworking-space booking tool, a developer wants a live progress panel while Claude reserves desks on a building's website. She streams the response, has started writing a parser for half-finished JSON arguments, and plans to fire each browser action the instant it appears.

Neither step suits the browser use tool (`browser_toolset_20260801`). In a streamed response, the `input` of each member call (a single browser operation such as `navigate` or `type`) is delivered as one complete `input_json_delta`, not in fragments. There is nothing partial to stitch together for these calls.

Execution should wait until the turn has finished. One turn may contain several `tool_use` blocks, known as a batch action. Once the whole turn is in, the app runs the batch sequentially, stops at the first failure, and returns one `tool_result` per block with `toolset_name` echoed.